**Amazon Bedrock from a remote Linux box**

Aiko's company sends model requests to Amazon Bedrock using a named AWS profile. She wants Claude working on a Linux analytics server, and she wants to pick up earlier work there later.

SSH remote sessions in Claude Desktop on third-party (3P), version 1.40609.0 or later, run the Claude Code engine on the host. On Amazon Bedrock, they can use a named profile and can resume a session that is saved on the host.

In Claude Desktop 20.12914.0 or later, when the configured credential kind is an AWS profile, a Linux or macOS host needs a profile of the same name, and Claude Desktop passes no credential. Commands that Claude runs on the host can use the same credentials. If the host's sign-in expires, messages fail until Aiko signs in there again, because Claude Desktop can't renew it.